**Q: I just opened a PR and there's no Claude Approvals check at all. No error, no comment. Wouldn't it tell me if something were broken?**

Not necessarily. Claude Approvals is a check on GitHub pull requests that reports who still has to approve, but when it can't run, it can post nothing at all: no check and no comment. Silence therefore doesn't show that everything is fine.

Begin with the causes you can verify yourself: whether the pull request is a draft, whether `.claude/approvals.yml` is on the default branch with `version: 1`, and whether anything has been pushed since that policy file merged. An Owner or Claude Ship admin can check the Claude organization's settings, and an owner of the GitHub organization or enterprise can tell you whether an IP allow list applies.